# Exercises: does this retry still redeem its fallback credit token?

Fallback credit (beta) on Claude Platform lets a retry on a fallback model redeem the token from a refused request, provided that the retry matches the original. Assume the Claude API and a token from `fallback-credit-2026-07-01`. Judge each edit.

1. The retry raises `max_tokens`, turns off `stream` and changes `service_tier`.
2. The JSON serializer reorders keys inside `tools`.
3. The retry adds `speed: "fast"`.
4. The retry keeps `fallbacks`.
5. The retry shortens `system`.
6. The retry changes the top-level `output_config.effort`.
7. The refused request had no `thinking` field, and the retry sends `"thinking": {"type": "disabled"}`.

**Answers**

1. Allowed. `model`, `max_tokens`, `stop_sequences`, `stream`, `metadata` and `service_tier` can change.
2. Allowed. The comparison runs on parsed requests, so key order and whitespace are ignored.
3. Not allowed. `speed: "fast"` can be removed but never added, and it can remain only where the fallback model has fast mode.
4. Not allowed. `fallbacks` must be removed.
5. Not allowed. `system`, `messages`, `tools`, `tool_choice`, `thinking`, `cache_control`, `output_config`, `mcp_servers`, `context_management` and `container` must match.
6. Allowed on the Claude API, Claude Platform on AWS and Microsoft Foundry, where effort can be changed, added or removed. The exceptions are a token from a message thread and a retry that must also omit `thinking` or `output_config.task_budget`.
7. Allowed. The exception is a retry that also drops a field that the fallback model rejects, an option limited to tokens from requests with `server-side-fallback-2026-07-01`.